To label each running background subagent with its kind, such as `general-purpose` or the name of a custom subagent, a host using the Claude Agent SDK for TypeScript filters the live task list for `task_type` equal to `"local_agent"` and reads `subagent_type`, which needs Agent SDK v0.3.293 or later. Every entry also supplies `task_id` and `description`, and may include `run_id`, `parent_task_id` and `ambient`. The list is the `tasks` array of `SDKBackgroundTasksChangedMessage` (Claude Code v2.1.203 or later).

```typescript
if (message.type === "system" && message.subtype === "background_tasks_changed") {
  for (const task of message.tasks) {
    if (task.task_type === "local_agent") {
      console.log(task.subagent_type, task.description);
    }
  }
}
```